**The `claude_code` preset and non-coding agents**

The `claude_code` preset loads Claude Code's system prompt into a Claude Agent SDK agent, and most of that prompt is coding guidance. For research, content or operations agents, this guidance competes with the instructions the agent actually needs. A custom system prompt string is the better choice for those tasks. With one, the SDK sends only the developer's text, and the developer replaces whatever tool guidance and safety instructions the agent still requires.